Get Workspace, an endpoint of the Claude Admin API, can tell you whether a workspace ID belongs to your organization's default workspace. Take the ID from the `anthropic-workspace-id` header of a Claude API response and pass it to Get Workspace, authenticating with an Admin API key. If the ID is that of the default workspace, the result includes `"name": "Default"`.